Speed can be purchased outright on the Claude API when faster output is worth a higher bill. For twice the standard token prices, Claude Opus 5.5 and Claude Fable 5.2 produce up to 2.5x more output tokens per second. Pick the setting before a conversation begins if it relies on prompt caching, because a mid-conversation change of speed causes a cache miss. The feature is fast mode, set with `speed: "fast"`.